While tidying up tools her company no longer seems to use, an IT administrator named Hana tries to switch off one of her organization's Anthropic APIs. The attempt is refused with HTTP status 400, and she wants to know why.

The error she received is `compliance_api_in_use`, part of the Claude API's Compliance Settings. It means the Compliance API can't be disabled because the organization has a feature that requires it.

```
HTTP status 400
error_code: "compliance_api_in_use"
```

Hana's next step is to read the error message, since it says which feature requires the Compliance API. That tells her what is blocking the change. If she needs help from there, Anthropic's documentation says to contact Anthropic support.